A shopper's plain-language question about gifts to get a daughter more interested in science can find product descriptions with similar meaning. In the Claude Cookbook's February 2024 Python notebook on retrieval-augmented generation with Claude and Pinecone, that question returned a science experiment kit among its matches. The question is first turned into a vector with Voyage's `voyage-2` model through the client `vo`, and the populated Pinecone index is then searched with its `query` method:

```python
USER_QUESTION = (
    "I want to get my daughter more interested in science. What kind of gifts should I get her?"
)
question_embed = vo.embed([USER_QUESTION], model="voyage-2", input_type="query")
results = index.query(vector=question_embed.embeddings, top_k=5, include_metadata=True)
```